**`permissions.disableBypassPermissionsMode`**

`permissions.disableBypassPermissionsMode` blocks Claude Code's `bypassPermissions` mode for an organization when it's set to `"disable"` in managed settings. `bypassPermissions` is the permission mode that runs everything without asking, with a few exceptions, and it's intended only for isolated containers and VMs.

```json
{
  "permissions": {
    "disableBypassPermissionsMode": "disable"
  }
}
```

It's distinct from `permissions.disableAutoMode`, which removes auto mode.